**The "Zoho Books not connected" path in month-end-prep**

"Zoho Books not connected" is the fallback path that the month-end-prep skill, in Anthropic's small-business plugin, defines for closing the month from exports. Claude is told to take it only when no Zoho Books entry works. If an unauthorized `small-business:zoho-books` entry sits beside the owner's own live Zoho Books connector, that counts as connected, and Claude should call the owner's entry instead. The rule is "One connector, two registrations" in `shared/connector-neutrality.md`.